**Which modules supply token validation to a Python MCP server**

To validate OAuth access tokens, a Python server built on the Model Context Protocol (MCP) SDK draws on three modules. The verifier base class and the object describing an accepted token come from `mcp.server.auth.provider`, under the names `TokenVerifier` and `AccessToken`. Authorization configuration comes from `mcp.server.auth.settings` as `AuthSettings`. The server class that takes both the verifier and the settings is `MCPServer`, found in `mcp.server`.

```python
from mcp.server import MCPServer
from mcp.server.auth.provider import AccessToken, TokenVerifier
from mcp.server.auth.settings import AuthSettings
```